Two numbers on a slide started an argument between a pair of sales trainers. One had written that Anthropic studied 129 people, the other insisted on 94, and both were citing the September 2026 Anthropic Education Report "How people check Claude's work".

Each figure is correct for a different thing. A total of 129 Claude Academy participants started an interview about how they check Claude's output. Of those, 94 fully completed it, including the survey module, which was the structured part of the interview as distinct from the open-ended work stories.

The slide can be fixed with the phrasing "129 interviews started, 94 fully completed including the survey module." The trainers should also keep the report's caveat that this sample skews experienced and technical, so the challenges of newer users are underrepresented.